Running a small agency, Kwame generates drafts through the Claude API for a magazine, a developer-tools company and a young startup. Writing "use a nice font" gives him little say over whether the type matches each client.

The typography-only prompt in the Claude Cookbook guide "Prompting for frontend aesthetics" (October 21, 2025) offers named fonts grouped by style. It is a fonts-only block in `<use_interesting_fonts>` tags, appended to the system prompt, and the guide's Python notebook runs it with `claude-sonnet-5-5`. Its list reads:

```text
**Impact choices:**
- Code aesthetic: JetBrains Mono, Fira Code, Space Grotesk
- Editorial: Playfair Display, Crimson Pro, Fraunces
- Startup: Clash Display, Satoshi, Cabinet Grotesk
- Technical: IBM Plex family, Source Sans 3
- Distinctive: Bricolage Grotesque, Obviously, Newsreader
```

The editorial row fits Kwame's magazine, the code aesthetic or technical row fits the developer-tools company, and the startup row fits his third client.